# Search list: strings to look for before installing `anthropic` 1.x (Python)

Run these searches on a codebase that uses the `anthropic` Python SDK 0.x. Each hit falls into a known category.

| Search for | What a hit means in 1.x |
|---|---|
| `completions.create` | The method and its `/v1/complete` call are dropped; rewrite as `client.messages.create()` |
| `HUMAN_PROMPT`, `AI_PROMPT` | Both `anthropic` constants are removed |
| `Completion` | The `Completion` types are removed |
| `AnthropicBedrock` | Check for Text Completions use, which is removed from this client too |
| `LegacyAPIResponse` | Replace with `anthropic.APIResponse` (sync) or `anthropic.AsyncAPIResponse` (async) |
| `with_raw_response` | Starting points for tracing response values |
| `with_streaming_response` | No edit |

Hits in the first three rows deserve the most time. Porting Text Completions, the older single-prompt-string interface, to Messages is the one part of this upgrade that is not mechanical.

The last two rows look alike and lead to opposite outcomes. `.with_streaming_response` has been returning `APIResponse` / `AsyncAPIResponse` since 0.x. `.with_raw_response` returned `LegacyAPIResponse`, imported from `anthropic._legacy_response`, and adopts those two classes only in 1.x.

Two strings are deliberately absent from the list: `.text` and `.parse()`. Searching for them directly surfaces many objects that have nothing to do with raw responses and must not be modified. Begin instead at each `.with_raw_response.` call and follow its result into variables, function return values and test fixtures. Edit only the reads found along that path, and where a read is already awaited, do not add a second `await`.